**Default workspace for platform auth mode OAuth tokens**

**Default workspace for platform auth mode OAuth tokens** is the Claude Console setting that picks where requests with customers' access tokens run for a Linked billing app (beta). It sits on the **Client authentication** tab and appears once an operator service account is saved. Click **Choose workspace**, select a workspace that isn't archived and that the service account is a member of, and click **Save**. The built-in workspace named **Default** is always selectable, because every service account is a member of it.